A cost query that starts ten days ago and gives no end time runs up to the present moment, while one that starts two months ago stops 31 days after `starting_at`. The Claude Enterprise Analytics API takes the earlier of those two points when `ending_at` is omitted from a cost or usage request. The resulting range can include time whose data is incomplete. To find where that certainly begins, read the response's `data_refreshed_at` timestamp, keeping in mind that earlier data might be incomplete too.